**Claude Tag Skills view: accounts, surface and audience**

The Skills view in Claude Tag analytics is a beta that Anthropic's changelog entry of October 26, 2026 lists for two account types, Team and Enterprise. The entry gives Slack as its surface and names IT and admins as the department it is aimed at. The view shows how often Claude runs each skill attached in Slack channels.